**One sign-in rule, several workspaces**

A game studio's build pipeline authenticates to Claude Platform through a federation rule that works in the staging workspace. The platform engineer wants it working in production too, without duplicating the rule.

In the Anthropic Terraform provider, the `workspace_id` on an `anthropic_federation_rule` enables that rule in a single workspace. Every `anthropic_federation_rule_workspace` resource enables it in one further workspace, so production needs one such resource.

Check `applies_to_all_workspaces` first. While it's `true`, the rule is enabled in every workspace regardless of what its `workspace_ids` list contains. Creating or destroying an `anthropic_federation_rule_workspace` then edits the list and does nothing more. If the engineer later destroys the production resource expecting to cut access while that flag is `true`, the workspace leaves the list but the rule remains enabled there.